**My coworker and I both did the end-to-end 4D workflow exercise. Should we put our finished materials side by side and see whose turned out better?**

Meeting is the right move, but comparing outputs is not its purpose. Claude Academy's AI Fluency for K-12 Educators course asks you to bring your log to a colleague and debrief so that you can share processes. The log is the record you kept while applying Delegation, Description, Discernment, and Diligence to a real task with AI. It gives you plenty to discuss, such as how each of you framed a request, what you changed or discarded and why, and where you looped back.